A two-person team has finished a server that exposes their recipe database to AI applications using an open protocol. They would like Claude users to find it in the catalog of integrations, and they are unsure whether their server is the right kind of thing or where to send it.

Claude connectors are built on the Model Context Protocol (MCP), so an MCP server is what a developer submits to Claude's directory of connectors. Since Anthropic's announcement on June 8, 2026, developers who wish to submit their MCP server to the directory can do so directly in Claude, in-app. If the team's server speaks MCP, that is their route. The same announcement introduced a dashboard, in public beta, that shows how published connectors in the directory perform across Claude product surfaces.